**Where do I actually get the Zoom Meeting SDK for Windows, and what file am I looking for?**

You download it from the Zoom Marketplace at marketplace.zoom.us. That is the instruction in the `zoom-meeting-sdk-windows` skill, which is part of the partner-built Zoom plugin in Anthropic's knowledge-work-plugins repository. The download is a zip archive named `zoom-meeting-sdk-windows_x86_64-{version}.zip`, where `{version}` stands for the SDK release you pick. Extracting the archive is the first step of the skill's quick start. After that, you copy the extracted `x64` and `x86` SDK files into your own Visual Studio project.